To cut calls to its identity provider, a nightly price-monitoring service requests one signed identity token per day and reuses it. The developer reasons that the token is fine whenever less than an hour remains before it expires.

Claude Platform OAuth (beta) measures the limit differently. For a client assertion, the JWT that authenticates an app to `auth.claude.com`, the cap applies to the distance between two claims. `iat` is the time the identity provider issued the JWT, and `exp` is its expiry. `exp` can be no more than the issuer's maximum lifetime after `iat`, and that maximum is 1 hour by default. Under the default, a 24-hour token breaks the rule even in its final minutes. With `iat` at `1791230000`, the latest allowed `exp` is `1791233600`. The service requests short-lived assertions instead.